**If I give Claude our NDA playbook and ask it to prep a review Project, what do I get back?**

In Claude Academy's NDA review example, Claude analyzed a firm's playbook, mutual NDA template and unacceptable terms list, then produced two files. One was an NDA Review Standards Guide in Word format, meant for upload to Project knowledge. It covered voice and tone principles, the comment structure, severity indicator definitions, a standard terms reference, unacceptable terms tables, escalation triggers and a quality checklist. The other was a Markdown file of project instructions, ready to paste into the Project's custom instructions field.